A data team lead at a retailer already has funnels and dashboards saved in Fullstory. Before connecting Claude, he wants to see what tools it has for exploring his setup and fetching things, apart from making new analyses.

The Fullstory connector's discovery and retrieval tools include:

```
discover_groups
discover_org_context
get_dashboard
get_funnel
get_funnel_sessions
get_journey
get_managed_funnels
get_metric
get_multi_metric_sessions
get_opportunities
get_opportunity
get_opportunity_stats
get_pages
get_segment
```

Two carry the `discover_` prefix and twelve carry `get_`. Among the latter, `get_funnel_sessions` and `get_multi_metric_sessions` refer to sessions, and three refer to opportunities. Fullstory's listing says that Claude discovers a product's pages, elements and events so questions map to it, and opens the sessions behind a drop.